Hiroshi is a platform architect at a company with many repositories. Some coding standards should hold everywhere, some matter to a single project, and a few concern only one folder of code. He wonders whether a rules tool can reflect those differences in reach.

The coding rules used by the Qodo Skills plugin are scoped hierarchically across three levels: organization, repository and path. Scope means the extent of code that a rule covers. These levels line up with Hiroshi's three cases, from the company as a whole, to one repository, to a path inside it.

Qodo Skills connects Claude Code to the Qodo platform so that developers can fetch and enforce these rules before committing. Besides its scope, each rule set is organized by severity: ERROR (mandatory), WARNING (recommended) and RECOMMENDATION (optional).